Good news reached Oluwaseun on Monday: Anthropic accepted his team's MCP connector. By Wednesday it still wasn't in the Claude directory. While waiting, he spotted an awkward sentence in the listing and is tempted to polish it first.

The connector's page in the Claude directory developer portal, at claude.ai/directory/manage, shows **Approved**. For an MCP connector, this means Anthropic approved the listing and it isn't in the directory yet. It goes live when someone who can edit the listing selects **Publish**, so the wait is on his team.

The rewrite has a cost. Editing the listing before publishing returns it to draft for another review. Oluwaseun can select **Publish** now, or fix the sentence and go through review again before the connector goes live.